Nikos coordinates research at an environmental nonprofit. He wants AI agents for water, soil and wildlife data to react to each other's findings as they appear, and he asks how that differs from having one agent assign all the work.

Anthropic's guide "Building Effective AI Agents" calls this a collaborative multi-agent system. Multiple specialized agents operate as autonomous entities and work together in real time, sharing information and coordinating actions to reach outcomes that exceed what any individual agent could do. The key differentiator from hierarchical systems, where a supervisor agent controls delegation, is that coordination emerges from the agents' interactions rather than being imposed by a central authority. In Nikos's setup, the three agents would communicate directly as peers, each contributing its expertise while keeping the broader objective in view.